# The public surface of the Anthropic Python SDK

The contributor guide for the anthropic-sdk-python repository, CLAUDE.md, defines the SDK's public API by a single test: if a name can be imported without an underscore, it is public, whether or not it has been documented. New modules, attributes and parameters therefore begin private and become public only on purpose. The reason is upkeep, since every public name has to be supported from then on. A helper, constant or parameter that only the SDK uses stays private even when exposing it would be convenient.

The contract with users is runtime behaviour. A change that only a type checker notices is not breaking. A subtle change in what the code does when it runs is breaking, even if every signature is unchanged.

Three practices keep old code working. A rename or removal leaves an alias behind. A behaviour change that users could depend on waits for a deprecation cycle or the next major version. New implicit behaviour ships together with a way to turn it off. Major versions are rare and are a maintainer's call, so a small, technically breaking change doesn't warrant one; its author describes the compatibility impact in the PR.

Dependencies and examples observe a similar line between users and internals. Optional dependencies meant for users are extras under `[project.optional-dependencies]`, and `[dependency-groups]` serves development only. Code that needs an extra which is missing raises `MissingDependencyError`, with a message naming `pip install anthropic[<extra>]`. The scripts under `examples/`, each runnable against a real backend, stay on public API, use current model IDs, read configuration from the environment, and omit debug prints and workarounds.